**Q: In the legal-clinic plugin's profile, what's the difference between Seed documents, Outputs, Workflow and Integrations?**

These are four of the ten sections that `/legal-clinic:customize` shows for the legal-clinic plugin in anthropics/claude-for-legal.

- **Seed documents** include the clinic handbook, jurisdiction rules, template letters, sample memos and form libraries.
- **Outputs** covers the supervisor guide format, client letter templates and memo scaffolds.
- **Workflow** covers case directories, the deadline tracker location and the review queue channel.
- **Integrations** covers document storage, Slack and court e-filing status, with fallbacks.

Two entries look alike but live apart: template letters are listed under Seed documents, while client letter templates are listed under Outputs.